**Our gateway stopped seeing custom headers from Claude Desktop. Config has `inferenceGatewayHeaders`. Why?**

That key name is retired. Claude Desktop v1.40609.0 (2026-08-27) deprecated `inferenceGatewayHeaders` in favor of `inferenceCustomHeaders`, and the old name was accepted only until October 7, 2026, 12:00 PM Pacific Time. After that cut-off, a configuration that depends on the old key sends no custom inference headers at all.

Rename the key to `inferenceCustomHeaders`. While you edit it, write the value as a JSON object such as `{"Name": "value"}`, because the same release also deprecated the string and list forms of that key, and those are rejected as malformed after the same cut-off.